`archive` is the operation on `client.beta().environments()` that retires an environment in Claude Managed Agents (beta) without interrupting the sessions that use it. The Anthropic Java SDK call takes the environment's ID. Afterward the environment is read-only, and sessions that already use it continue. Deletion has a stricter rule: `delete` works only if no sessions reference the environment.

```java
// Read-only from now on; existing sessions continue
client.beta().environments().archive(environment.id());
```